HTTP 403 from Claude Models on Google Cloud (Anthropic managed) may originate with Google. Two checks come first. Confirm that the `claude.googleapis.com` service is enabled on the Google Cloud project, and confirm that the caller has `roles/claude.user` or `roles/claude.admin`. Organization-level routes, whose paths start with `/v1/organizations/`, accept only `roles/claude.admin`. If the service and the role are both in order, treat the error as an ordinary Claude API 403 Forbidden.